Enterprise Frontier Safeguards appears twice in the Claude Platform flow where a vendor's customers (end customers) apply to Anthropic for zero data retention (ZDR). On the vendor's side, Anthropic must approve the company for it; the vendor doesn't have to set it up and may accept the Platform Zero Data Retention terms before approval comes. On the end customer's side, the form to fill in is the Enterprise Frontier Safeguards application, listed under **Programs** in the Verification Portal, and that holds even when ZDR is all the end customer needs.